**Lost cache hits in requests that reason**

Cache hits that disappear in a Claude API application are worth examining in light of its reasoning setup, because some things invalidate the prompt cache when Claude's thinking is in use. Marking the reasoning itself as a breakpoint is no remedy, since the API refuses `cache_control` on a `thinking` block with an `invalid_request_error`. A breakpoint on a block that comes afterward caches the preceding reasoning as well. Anthropic treats this interaction between thinking and prompt caching under the topic of thinking context and caching.